Code Review, the `/code-review` command, Ultrareview, Claude in your own CI, and your own reviewer are five ways to get a code review from Claude. The CI option uses GitHub Actions or GitLab CI/CD, and your own reviewer is written as a Claude Code subagent or skill. The five differ on three points: what starts a review, where it runs, and who can use it.